"Action items without owners and due dates don't get done — be specific." That warning matches the design of a task list in which every action is tied to a deal, an owner and a due date, given a priority of P0, P1 or P2, and marked Open, Done or Blocked. One such list covers all deals together. Both the warning and the list belong to the deal-tracker skill in the investment-banking plugin of Anthropic's anthropics/financial-services repository.